The ZoomInfo connector for Claude can find lookalikes of a user's best customers. It also gives contact recommendations that are ML-ranked (ranked by machine learning) and tuned to one of three motions: prospecting, deal acceleration or renewal. ZoomInfo's Claude marketplace listing adds that any result set can be saved as an audience in ZoomInfo for activation.